# Worked example: from a weather lookup to a screenshot

This example traces two tool use exchanges between a developer's server and Claude. A tool schema describes functionality that Claude may ask for, and a tool use request is Claude's reply naming the tool and its required inputs.

**Exchange 1: a weather tool**

1. The server sends "What's the weather in San Francisco?" along with the schema for `get_weather`.
2. Claude analyzes the question and decides a tool is needed.
3. Claude replies with a `toolUse` request that names `get_weather` and supplies the location parameter.
4. The server runs the function, which fetches the weather data and returns "Sunny".
5. The server sends that result back to Claude.

**Exchange 2: computer use**

Now the server offers the computer tool, and a user asks what is currently on the screen. The five steps repeat in the same order. The server sends the question and the tool schema, Claude decides to use the tool, and Claude's tool use request asks for a screenshot. The server takes the screenshot in its environment and sends the result to Claude.

A screenshot is only one of the options. Claude could also have requested a mouse movement or click, typed input or a key combination, scrolling, or another interface interaction.

In both traces the work in step 4 belongs to the developer. Claude never fetched the weather itself, and it does not directly control the computer either. It issues tool use requests, and the developer's infrastructure turns each one into a real click, typed text or captured screen.